While tidying deployment settings, a DevOps engineer switches the sandbox API version to automatic detection and removes the setting for how sessions get their sandboxes, assuming that one will be detected too.

`cma-dispatcher` does not allow that combination: `-api-version auto` needs `-claim-mode`. The dispatcher gives each CMA session a Kubernetes sandbox pod by one of two paths. On the claim path (`sandbox_claim`) it creates a SandboxClaim, and the pod authenticates with a projected service-account token. On the direct path (`direct`) it creates the Sandbox itself, and the pod presents a per-sandbox nonce. An explicit mode ensures that upgrading the cluster cannot move the dispatcher from one path to the other.

He restores the flag beside `auto`. His cluster uses the GKE add-on, which needs the direct path:

```sh
cma-dispatcher -api-version auto -claim-mode direct
```